# Adoption checklist for Claude Managed Agents

Review these points before building on Claude Managed Agents.

**Release stage.** The product is in beta, and its beta header value is:

```
managed-agents-2026-04-01
```

**Platform.** Four platforms offer it, each at beta status: the Claude API, Amazon Bedrock, Claude Platform on AWS, and Claude Models on Google Cloud (Anthropic managed).

**Data retention.** Zero data retention (ZDR) is not available for Managed Agents, apart from self-hosted Managed Agents under Legacy ZDR. Sessions hold state, and transcripts remain until you delete them, so decide when your application removes old sessions. Deleting one produces `session.deleted`, which closes any active event stream.

**Self-hosting duties.** A `self_hosted` environment makes your integration responsible for the results of `agent_toolset` calls, which are returned in `user.tool_result` events. Using the SDK helpers or the CLI takes care of this automatically. The event has no role in sessions with other environments.

**Cost visibility.** Plan to record `session.usage`. Each such event is a snapshot of the session's cumulative usage and tracked list cost. Since the figures are running totals, store the latest snapshot instead of adding snapshots together. A budget appears in the event only if the session has one, so handle sessions without it. A budget's amount is expressed in cents, which makes "500" equal to $5.